`request-id`, taken from the final page of an export, is one of five values to log when attesting that a Compliance API export run completed. The others are the starting cursor, the terminal `last_id`, the number of records exported, and the run timestamp. This log has to come from the client, because the list endpoints of Anthropic's Compliance API supply no `total_count` field and no checksum to verify the run against.